The Break reminders setting in Claude controls how much daily time with Claude passes before a nudge appears. To set it, open Claude on the web or Claude Desktop and go to Settings > Wellbeing, or Settings > Time and focus in the older Settings layout. Under Break reminders, use the dropdowns to choose the amount of time. The feature is in beta on the Free, Pro, Max, and Ultra plans.